**Q: I thought "scan my branch at high" was the deepest check the Claude Security plugin for Claude Code could do on a diff. A colleague says there's more. Who's right?**

Your colleague is. For a change scan, meaning a scan of only a set of changes such as a branch's diff, there is a more thorough option. Replace the scan effort in your request with `--change-scan-effort high`:

```text
/claude-security scan my branch --change-scan-effort high
```

With this option, more agents read the change than at `high` scan effort. The tradeoff is that the scan takes longer and costs several times as much. The report differs too: it also lists vulnerabilities that are older than the change, so expect findings that your branch didn't introduce.